# Incident write-up: a staging check that never used the staging profile

**Background.** An engineer on macOS had set up the `ant` CLI for Claude Platform months earlier by making an API key permanent in zsh:

```bash
echo 'export ANTHROPIC_API_KEY=sk-ant-api03-...' >> ~/.zshrc
source ~/.zshrc
```

On bash, the same two lines target `~/.bashrc`. Either way, every new shell starts with the key set.

**What happened.** She later needed a second workspace. A token from `ant auth login` is scoped to one workspace at most, so she created a named profile for it. That sign-in made the new profile active, and she switched back afterward:

```bash
ant auth login --profile staging
ant profile activate default
ANTHROPIC_PROFILE=staging ant models list
```

The last command ran, but its request carried the API key and not the `staging` token.

**Cause.** `ANTHROPIC_API_KEY` and `ANTHROPIC_AUTH_TOKEN` both outrank the active profile, and they outrank a profile named through `ANTHROPIC_PROFILE` as well. `ant` had printed a note on stderr saying that the environment credential was in use, and she had overlooked it.

**Fix.** She updated to the latest version of `ant` and moved to the flag form:

```bash
ant --profile staging models list
```

In the latest version, `--profile` makes API requests ignore both variables, unless a key or token is piped to the command. Like the environment form, it applies to that one command, and `default` stays active for later ones.

**Follow-ups.**
- Use `--profile` in any shell where a key is exported from a startup file.
- Keep stderr visible when checking a new profile.
- Pass `--workspace-id` at sign-in to select the workspace without the browser picker.